Players of a chess-coaching app on Claude Mythos 5.2 get advice, go off to play a 20-minute game, and return to the same long conversation. The developer is about to pay extra so that the stored history lasts an hour.

A cheaper route usually exists on this model. In Claude prompt caching, the 1-hour lifetime (TTL) costs a 2× write. For 5-60 minute pauses on Claude Fable 5.2, Claude Fable 5.1 and the Mythos counterparts, the app can stay on the default 5-minute TTL and send keep-alives: the previous request, re-sent with `max_tokens: 0` and `stream` off shortly before the entry would expire. Each one bills only a cache read, which costs 0.025× base input price on these models.

At those prices the keep-alive beats the 1-hour TTL unless pauses regularly approach an hour. Requests with structured outputs (`output_config.format`) or inside Message Batches still need the 1-hour TTL.